The intake interview run by `/product-legal:matter-workspace new <slug>`, in Anthropic's claude-for-legal product-legal plugin, gathers seven items about a new matter. It asks for the client (the party represented, or the internal business unit if in-house) and the counterparty, of which there may be several. It then covers the matter type, the confidentiality level and key facts in 2–5 sentences. The last two items are matter-specific overrides to the practice playbook and the slugs of any related matters.